Similar account codes deserve particular attention, because an entry posted to the incorrect general ledger account is a wrong-account error. Entering a credit as a debit, or the reverse, is a wrong-sign error. When total debits and credits differ, the entry is unbalanced; the system should block that, yet manual entries should be checked anyway. All three definitions come from the common errors list in `journal-entry-prep`, a skill in Anthropic's finance plugin.